Forwarding chunks to the screen is only part of what a production chat app does with a streamed Claude response. After the last piece has arrived, the app typically saves the full message. It also needs error handling, because problems can come up during streaming. These two responsibilities apply to applications that receive Claude's output through the `converse_stream` function on Amazon Bedrock.